A research-tools developer has a Claude Opus 5.5 agent working through hard physics calculations in a sandbox, and users want answers sooner.

One Claude API technique is to show the model elapsed time. This sentence goes at the end of the task in the first `user` message, after a blank line:

```
Time matters here: do not spend time that can be avoided, and the earlier a correct result is obtained, the better.
```

Before every request, a clock such as `[elapsed 252s]` is appended to the newest `user` message. The gain here may be small. On Anthropic's internal set of 70 research-level physics problems, a single Claude Opus 5.5 agent at `medium` effort took 7% less time and cost 4% less on the typical problem, but scored 3.0 points lower (95% interval 0.4 to 5.6 lower). For a team, meaning a lead agent able to start helpers, typical time shifted 3% or less with no clear score change.